**The minimum needed to reference a stored PDF or text file**

Only a block type and a source are needed to point a Claude Messages API request at a PDF or plain text file that was uploaded with the Files API. That block type is `document`:

```json
{
  "type": "document",
  "source": {
    "type": "file",
    "file_id": "file_011CNha8iCJcU1wXNR6q4V8w"
  }
}
```

Anything further is optional. To name the document, add `title`. To describe it, add `context`. To turn on citations, add `"citations": {"enabled": true}`. A request can include any of these three fields or leave all of them out.